**Q: If someone in our organization approves an OAuth app that asks to connect, is there a record of it anywhere in the Claude Compliance API?**

There is. The activity feed at `GET /v1/compliance/activities` uses the type `platform_oauth_connection_granted` for this event. It records that a member of the organization approved an OAuth app's request to connect, which creates a new OAuth connection. An OAuth connection is the consent given to an OAuth app.

The new connection is identified by the required `oauth_connection_id` field, which holds its tagged ID. To list only these approvals, filter by type:

```
GET /v1/compliance/activities?activity_types[]=platform_oauth_connection_granted
```